One organization-level configuration is enough to bring chat, Claude Code, Cowork and other Claude Enterprise surfaces under inspection by an organization's data loss prevention server. Tool calls that go through MCP connectors, skills and plugins fall under the same setting. An organization gets this coverage by turning on inference hooks, the beta feature Anthropic announced on August 5, 2026.